**A microphone reset that affects every app on a Mac**

Losing microphone access in Zoom, Slack and all other Mac apps at once is a possible side effect of troubleshooting Claude Code voice dictation. Every affected app must ask for permission again on its next use, which is why this kind of reset should be avoided while a call is in progress. The cause is leaving the app identifier off the reset command. The first line below revokes access for all apps, while the second names one terminal by its bundle ID:

```
tccutil reset Microphone
tccutil reset Microphone <bundle-id>
```